**Q: My company doesn't let us use our repo for this sort of thing. I heard I can still take Anthropic's Claude Code, Level 2 workshop without company code. True?**

True. Anthropic provides a practice repo for that situation, so no company code is needed. The workshop asks participants to bring one engineering project that they would like to hand off to Claude Code and to work in their own repo where their company allows it. When the company doesn't allow it, as in your case, you use Anthropic's practice repo instead.